Marek maintains an internal Ubuntu package mirror with only a trimmed set of packages. He assumes that one large installer file will bring everything Claude needs to his disconnected developer machines.

It won't. The offline Linux package of Claude Desktop on third-party (3P), a `.deb` for Ubuntu 22.04 or later, contains Claude Desktop, the Claude CLI binary and the VM workspace bundle. System packages are not inside it. `apt` pulls those from the mirror that the devices already use, so Marek checks that his mirror carries:

* the QEMU and UEFI firmware packages, for tasks
* `bubblewrap` and `socat`, for the sandbox in Code sessions
* `openssh-client`, for SSH remote sessions
* `gnome-keyring`, for saved sign-ins and keys, unless the device has KDE Plasma

The list of task packages also names `virtiofsd`, which is optional with the offline package.